**Making every teammate's clock read the same way**

Priya leads a small backend team that uses Claude Code. When they compare notes, one person's finished turns end with `done 6:05 PM`, and she would like everyone to see a 24-hour clock instead.

The Claude Code setting for this is `timeFormat`. It decides how Claude Code writes the times in its interface, including the time at the end of each turn duration message and the timestamps in the transcript viewer. The default is `"auto"`. The key works in any settings file: user (`~/.claude/settings.json`), project (`.claude/settings.json`), local (`.claude/settings.local.json`), or the managed settings that an organization deploys. Priya adds it to the project file:

```json
{
  "timeFormat": "24-hour"
}
```

Her teammates need Claude Code v2.1.257 or later, which is the version that `timeFormat` requires.